**I've got spare budget and a fairly small eval for my Claude app. Is running every prompt several times a sensible use of it, and how would I log that?**

It is sensible. Model outputs vary from run to run, and repeating each prompt, a setting called reps per prompt, tightens the score estimate. That pays off most on a small set or when the budget has room. Choose the count deliberately instead of letting it default.

With more than one rep, record each case as "k of N reps passed", for example "2 of 3 reps passed", rather than a single pass or fail.

Watch what actually gets repeated. Reps tighten only the noise they re-sample: if your runner builds a generated artifact once and reuses it across reps, the build variance stays untouched.